**Does running your own server change Anthropic's retention of model calls?**

With the Claude API as the inference provider, the service that answers model calls, self-hosted Claude Managed Agents follows the data retention agreement and settings that your organization already has with Anthropic. For standard retention, read the commercial data retention policy. Check the model too, because some models have their own retention requirement that holds everywhere they're offered. An organization whose other Messages API calls are covered by a legacy zero data retention arrangement gets the same coverage for these calls; that arrangement is called Legacy ZDR.